Curiosity about when his key gets used leads a developer at a furniture maker to plan a small dashboard. His assembly-instructions chatbot runs on Claude, its data will be encrypted with a key held in Google Cloud, and he expects each use to show up in the logs automatically.

One setting has to change first. For customer-managed encryption keys (CMEK) with Google Cloud KMS, where Anthropic uses a key that the customer created, the relevant records are the Cloud KMS Data Access audit logs. They are off by default.

He should turn on both kinds, Data Read and Data Write, as part of preparing Google Cloud for the setup. With those on, Cloud Logging records Anthropic's use of the key. Google explains the configuration at https://docs.cloud.google.com/logging/docs/audit/configure-data-access.